A non-promptable offering built on Claude is one whose limits are enforced by the product itself. The system prompt contributes to those limits, but it can't carry the classification alone. The product also has to restrict what end customers (the people using the offering) can send to Claude, what they can see from Claude, or both. A developer who has written a careful system prompt and added nothing else hasn't yet built an offering that counts as non-promptable.